**Q: Which endpoint do the ZDR and HIPAA statuses for Claude PDF support refer to?**

They refer to `/v1/messages`, the Messages API endpoint. That path is the applicable endpoint for both data handling statuses of Claude's PDF support, and each status has its own condition. Zero data retention (ZDR) is eligible, although restrictions apply to Covered Models. HIPAA is eligible only for PDFs sent inline through the Messages API, so calling `/v1/messages` is not enough by itself: a request to that endpoint whose document block references a Files API upload by `file_id` doesn't qualify for HIPAA eligibility. Check the endpoint first, then the model for ZDR and the delivery method for HIPAA.